**To debug preserved-thinking mismatches, can I just rebuild the requests from our database models? It's far easier than logging traffic.**

It is easier, but it can erase the bug you are hunting. The Claude API's prefix check, which verifies that the conversation before a replayed thinking block is unchanged, runs on the request as you sent it. When your application re-serializes history on its way out, the check can catch that change. A capture reconstructed from ORM rows or domain objects hides that re-serialization, so the history looks consistent while real requests fail. Record the requests at the HTTP layer, where you see the bodies that actually left your service.